Scanning a Terraform output, Nadia, a bookkeeper at a small design agency, sees a session spending cap of "2500" on a Claude Managed Agents deployment and worries that someone allowed two and a half thousand dollars per session.

The figure is $25.00. In the Anthropic Terraform provider's `anthropic_beta_deployments` data source, `budget.limit.max_list_cost.amount` is given in minor units of the currency, which for USD means cents. It is written as an integer decimal string with no leading zeros: "2500" is $25.00, "500" is $5 and "50" is fifty cents. The field is a string rather than a number so that no float rounding is ever applied to it. When Nadia copies these caps into her records in dollars, she divides each amount by 100. The neighbouring `currency` field, `USD`, tells her which currency the cents belong to.